`final_message()` has two valid positions on an accumulating stream (one opened with `accumulate()`) in the Claude API Rust SDK. It can be awaited after a `try_next()` loop has printed the text deltas, the fragments of streamed text. It can also be awaited directly, with the loop left out, when only the complete message is needed. The code below shows the first form, and deleting the `while` block gives the second.

```rust
let mut stream = client.messages().create_stream(params).accumulate().await?;
while let Some(event) = stream.try_next().await? {
    if let Some(text) = event.text_delta() {
        print!("{text}");
    }
}
let message = stream.final_message().await?;
```